**I have pass rate and cost for each effort level from my Claude API tests. How do I turn that into a decision?**

Line the results up by `output_config.effort` level and classify the curve as one of three shapes.

A flat curve means the lower setting does this workload's work, so the extra spend at the higher setting isn't needed. A steep curve means the higher setting is earning its cost, and you now have a measured number for what lowering it would lose. A mixed curve means some tasks flip between passing and failing as the setting changes. In the mixed case, write down exactly which tasks flipped, since those are the ones to handle separately.